**Who runs Zoom breakout rooms once they are under way**

When breakout rooms are already running in a meeting built on the Zoom Windows Meeting SDK, someone has to manage them, take in help requests, assign users to rooms and send broadcasts. All four jobs fall to a single role. The breakout rooms example in the Zoom plugin, part of Anthropic's knowledge-work-plugins repository, names that role Admin, and code reaches it through the `IBOAdmin` interface.